**Surely a 4xx from Claude is final and the .NET client just hands it back? I only expect retries on server faults.**

Three 4xx statuses are exceptions to that. With no configuration at all, the Anthropic C# SDK retries 408 Request Timeout, 409 Conflict and 429 Too Many Requests. It also retries 5xx server errors, as you expected, along with connection errors and timeouts.

The default budget is up to two retries, so one request can be attempted three times in total. One caveat applies to the status list: when a response from the Claude API includes an `x-should-retry` header (`true` or `false`), the SDK follows that header instead of the status code. The `MaxRetries` property changes the number of retries.